**Q: I add up Chat and Cowork usage each month for our report. Since we turned on the merged experience, there's a third line. Is it an extra charge, and should I count it?**

Count it, but it isn't a new kind of charge. On Claude Enterprise, usage of the unified Claude experience is reported on its own line, named Chat and Cowork unified. Only the place where usage is filed changes; how it is counted and billed stays the same. When you total Chat and Cowork spend, tokens, or messages, include the unified line, or your totals will miss that usage. Headcount is handled differently: use the overall active users count for that figure.